**`ToolsetUsageError` passes through `tool_result` and the tool runner**

`ToolsetUsageError` signals that the browser toolset (beta, Anthropic Python and TypeScript SDKs) was used wrongly. The SDK raises it for a configuration error, for misuse of the SDK during a call, and for a call made after `close`. It isn't caught by the tool runner, which runs the agentic loop for you. It also isn't caught by `tool_result` (TypeScript: `toolResult`), which answers calls in a loop you write. Whichever of the two you called, the exception propagates to your calling code.